**Q: If I send a cut-off answer back as an assistant message, don't I have to trim it to the last full sentence first? Mine broke off halfway through a clause.**

On legacy Claude Haiku 4.5, the only model that accepts this prefill continuation, a mid-sentence break is fine. The May 8, 2024 Claude Cookbook notebook sent the truncated text back as it was. Its first response stopped at "causing the rest of the flock". The second began with "to disperse in a whirlwind of vibrant colors" and went on to finish the story. In the Python SDK, where `message2` holds the second call's result, the continuation is read like this:

```python
print(message2.content[0].text)
```

Current models (Claude Opus 5.5, Claude Sonnet 5.5, Claude Fable 5.1, Claude Haiku 5.5) return a 400 when a request ends with an assistant message.